# Questions administrators ask about the Claude Desktop on 3P status line

The status line in Claude Desktop on third-party (3P) is one line of text above the message box, printed by a program that the `sessionStatusLine` key names.

**What kinds of file can the program be?**
Windows accepts an `.exe` file or a `.ps1`, `.cmd`, or `.bat` script. macOS and Linux accept an executable file, for example a compiled program or a script that begins with `#!`. The interpreter named after `#!` isn't checked by the app, so install it where users can't alter it. Start Python with `-I`, as in `#!/usr/bin/python3 -I`, or it will also run code from the user's folders.

**Can my script read an `ANTHROPIC_*` variable or rely on `PYTHONPATH`?**
No. The program inherits the app's variables except `ANTHROPIC_*`, `CLAUDE_*`, `ELECTRON_*`, `GIT_*`, and those that affect which code a program loads. `PYTHONPATH` and `LD_LIBRARY_PATH` are in that last group.

**Can I make a warning bold or orange?**
Neither works. Bold has no effect, and unsupported colors appear gray, which is also the default. The six available colors are red, green, yellow, blue, magenta, and cyan, set with ANSI codes `31` to `36` or `91` to `96`. Code `0` or `39` switches back to gray.

**Why did "Session cost (estimate)" disappear?**
On version 4.16336.0 or later with `inferenceModelPricingEnabled` on, the status line replaces that built-in line.

**Can I show a notice without installing anything?**
Set the `banner` key, which puts a notice across the top of the app window with no program. For a message that each user can close, on the start screen or in a dialog, set `organizationAnnouncement`.